# File Write Validation: Command Hook Versus Prompt Hook

The plugin-dev toolkit's hook migration guide (anthropics/claude-plugins-official) compares two `PreToolUse` hooks for guarding file writes in a Claude Code plugin. One is a command hook, which runs a script; the other is a prompt hook, which gives an LLM written criteria and requires no script file.

The command version uses matcher `"Write"` and the entry `{"type": "command", "command": "bash validate-write.sh"}`. Its script makes two tests:

```bash
#!/bin/bash
input=$(cat)
file_path=$(echo "$input" | jq -r '.tool_input.file_path')

# Check for path traversal
if [[ "$file_path" == *".."* ]]; then
  echo '{"decision": "deny", "reason": "Path traversal detected"}' >&2
  exit 2
fi

# Check for system paths
if [[ "$file_path" == "/etc/"* ]] || [[ "$file_path" == "/sys/"* ]]; then
  echo '{"decision": "deny", "reason": "System file"}' >&2
  exit 2
fi
```

The prompt version uses matcher `"Write|Edit"` and this entry in the `"hooks"` array:

```json
{
  "type": "prompt",
  "prompt": "File path: $TOOL_INPUT.file_path. Content preview: $TOOL_INPUT.content (first 200 chars). Verify: 1) Not system directories (/etc, /sys, /usr) 2) Not credentials (.env, tokens, secrets) 3) No path traversal 4) Content doesn't expose secrets. Return 'approve' or 'deny'."
}
```

| Aspect | Command hook | Prompt hook (per the guide) |
|---|---|---|
| Matcher | `Write` | `Write\|Edit` |
| System paths | Hard-coded `/etc/` and `/sys/` | Natural understanding of "system directories", with /etc, /sys and /usr named |
| Symlinks | Not understood | Handled |
| Edge cases | Misses `/etc` versus `/etc/` | Handled |
| File content | Not considered | Considered, and secrets in it can be detected |

The script inspects only the path. The prompt adds a preview of the first 200 characters of content and a check for credential targets such as `.env`, tokens and secrets, neither of which the script tests.